A data analyst would rather inspect raw before-and-after records than read a summary, and he needs to know which files hold what. In Anthropic's `anthropics/single-agent-loop-kit` repository, the recorded support-desk run lives in `examples/support-desk/example-run/`.

`results/baseline/` holds 24 graded rows and 24 traces for the system as it started, a router plus six subagents. `results/v1/` holds the same for the returns fold, the change that folded the returns subagent into the main agent. It also contains `change.md`, a one-line note of what changed. The code change behind v1 is `fold-returns.diff`, which sits in `example-run/` itself. The count of 24 matches the setup of the 2026-10-08 run: twelve eval tasks with two reps per variant. He can read `change.md` for the short description, open the diff for the code, and compare the graded rows and traces in the two results folders.